Every Monday at 9:00 Los Angeles time, the Field monitor deployment for Claude Managed Agents is due to run its weekly scan. A recurrence like this is written as a cron `expression` together with a `timezone`, marked `type: cron`. All three settings belong to the `schedule` block of the deployment YAML.

```yaml
name: Weekly field digest
schedule:
  type: cron
  expression: "0 9 * * 1"
  timezone: America/Los_Angeles
```